Processing and analyzing the data from every submission that a line of business receives was the goal when AIG, a global insurance organization, started collaborating with Anthropic on underwriting workflows. That goal applied to the lines of business where the tool is deployed. Claude 2.0 was the first model that the company built on, and the result was named Underwriting by AIG Assist.